**Lock Claude Code plugins to our approved marketplace only. Which setting?**

`strictKnownMarketplaces`, in managed settings. List the one marketplace you approve, and plugins can come only from there:

```json
{
  "strictKnownMarketplaces": [
    {
      "source": "github",
      "repo": "acme-corp/approved-plugins"
    }
  ]
}
```

Replace `acme-corp/approved-plugins` with your own GitHub repository. Administrators deploy this in `managed-settings.json`, through MDM, or through server-managed settings. It does a different job from `extraKnownMarketplaces`, which a team puts in its committed `.claude/settings.json` to register a marketplace on each clone. The `strictKnownMarketplaces` key is the one that restricts where plugins may come from.